# Code Review: Moving a Python Script to Claude Platform on AWS

A developer submitted this change to point a summarizing script at Claude Platform on AWS, the Anthropic-operated route to the Claude API that runs through AWS infrastructure:

```python
from anthropic import AnthropicAWS

client = AnthropicAWS()
client.messages.create(
    model="anthropic.claude-sonnet-5-6",
    max_tokens=1024,
    messages=[{"role": "user", "content": "Summarize this changelog."}],
)
```

**Comment 1, on the model ID (must fix).** The `anthropic.` prefix is the convention of Amazon Bedrock, which is a different, AWS-run service. Claude Platform on AWS takes the plain first-party string, so this line should read `model="claude-sonnet-5-6"`.

**Comment 2, on the dependency.** The setup instructions should install the SDK with its `aws` extra: `pip install -U "anthropic[aws]"`.

**Comment 3, on the constructor (fine as written).** Calling `AnthropicAWS()` with no arguments is valid because the client reads the region and the workspace ID from the environment. The deployment has to define `AWS_REGION` and `ANTHROPIC_AWS_WORKSPACE_ID`.

**Comment 4, on the follow-up ticket.** The author proposed an adapter layer to translate calls for AWS. None is needed, since an `AnthropicAWS` instance is used just like `Anthropic()`: `client.messages.create(...)` keeps its shape, as do beta calls such as `client.beta.sessions.*`. Anthropic operates the service, so the API surface keeps same-day parity with the first-party API, apart from per-feature exceptions.

The approved version:

```python
from anthropic import AnthropicAWS

client = AnthropicAWS()
client.messages.create(
    model="claude-sonnet-5-6",
    max_tokens=1024,
    messages=[{"role": "user", "content": "Summarize this changelog."}],
)
```